**Removing the sentence buffer from a Claude voice assistant**

Waiting for complete sentences and synthesizing them separately makes a Claude voice assistant's speech sound disconnected. The alternative is to drop the wait: each chunk of text goes to the text-to-speech engine the moment it arrives from Claude's stream, whether or not a sentence has ended. In the Claude Cookbook notebook "Low latency voice assistant with ElevenLabs", the interface that allows this direct streaming of text is the ElevenLabs WebSocket API.